**Q: I have an Admin API key for our organization, so I assume that's what I use for `GET /v1/organizations/service_accounts`?**

No, Admin API keys are not accepted there. The List Service Accounts endpoint in the Claude API's beta organization API requires an OAuth access token that carries the `org:admin` scope. You can get such a token in two ways. One is to log in with the `ant` command and request the scope:

```bash
ant auth login --scope org:admin
```

The other is a workload identity federation (WIF) rule. Whichever route you take, pass the resulting OAuth token as the bearer value in the `Authorization` header when you call the endpoint.